A user researcher, Adaeze, is assembling a findings report and wants a participant's precise words about a confusing checkout screen. She recalls the participant's company and roughly which week they spoke, but nothing more.

The Granola plugin for Claude, listed in the Claude Marketplace, connects Claude to Granola, an AI notepad for meetings. It supports searching by topic, person, company or date, browsing Granola folders, and pulling exact quotes from transcripts.

Adaeze can start from either detail she remembers, asking Claude for meetings with that company or meetings from that week. If she filed her interviews together, she can browse that Granola folder instead. Then she asks for the exact quote about the checkout screen. That last step relies on a transcript, and transcripts need a Granola Business or Enterprise plan.